**Q: Two things: who confirms whether Access Transparency is already active for our Claude organization, and who do we ask if it isn't?**

Your Anthropic account representative handles both. The representative can tell you whether your organization has Access Transparency enabled, and is also the contact for requesting it. Access Transparency writes an `anthropic_access` activity to your Compliance API Activity Feed each time an Anthropic employee views your covered content. It is available to eligible customers, and your contract terms or the same representative can settle eligibility. One exception applies to requests: platforms that serve Claude to their own end users can't get it on request, although attaching a customer-managed key can turn it on for them.